An IT administrator at a logistics firm is tidying up internal tools. One colleague built an add-on that several people now use, and the administrator wants to see who was given access to it, with the newest grants at the top.

The List Plugin Shares endpoint of the beta organization API on the Claude Platform answers this. It applies to a member-owned Plugin, meaning a Plugin whose owner is a member of the organization, and it lists the shares that this owner has given. The results are ordered most recently granted first, so the latest grants appear before older ones.

The administrator sends a GET request with the Plugin's identifier in place of `{plugin_id}`:

```
GET /v1/organizations/plugins/{plugin_id}/shares
```